**What the search reads from other sessions**

Claude's search of other chats and tasks in Claude Desktop on third-party (3P) reads what the user and Claude wrote, the names of attached files, text that the user added to a message (such as pasted text), and the names of the tools that Claude used with the paths of their files. Tool results aren't included. In Claude Desktop 20.24353.0 or later, tool input is included, such as commands and the text of files that Claude wrote. The app masks some passwords and keys in that input, but not all.